**Seeing Claude Code's tool calls and locating the log**

Reviewing the tool calls and responses from a Claude Code session needs no setup, because everything is already written to a JSONL transcript holding the full history. To keep a running list of where those files are, a SessionStart hook can pull the location out of its stdin JSON with jq and append it to a log:

```
jq -r '"Session: " + .transcript_path' >> ~/.claude/sessions.log
```

The value being read is one that all hooks are given, the `transcript_path` field.